Switching a Claude API request from Claude Opus 5.6 to Claude Fable 5.2 without setting effort changes the default from `medium` to `high`. A switch to Claude Sonnet 5.6 or Claude Haiku 5.5 keeps it at `medium`. All four models can decide for themselves how much to think, guided by effort, which is called adaptive thinking. That mode is marked always on for three of them, with Claude Haiku 5.5 marked simply as adaptive.